**Could someone walk me through emptying a classic project so the Compliance API will let me delete it? I only have the project ID.**

You also need user IDs, because the `project_ids[]` filter on the chat list requires at least one `user_ids[]` value. For a classic project (`is_coordinated` is `false`) that returns 409 Conflict over attached chats, the steps are:

1. Enumerate user IDs through List organization users.
2. List the project's chats for those users.
3. Delete each chat that is returned.
4. Send the project delete again.

Steps 2 to 4 as requests:

```http
GET /v1/compliance/apps/chats?user_ids[]={user_id}&project_ids[]={project_id}
DELETE /v1/compliance/apps/chats/{claude_chat_id}
DELETE /v1/compliance/apps/projects/{project_id}
```

The project delete is refused while the project still has chats attached, so cover all of them before the last call.